**Why the first cached call costs more**

A two-call conversation on the Claude API came out 32% cheaper overall even though its opening call was more expensive. In the Claude Cookbook's August 9, 2026 demo, which ran on Opus with a ~13K-token system prompt and tool prefix, call 1 rose from $0.0659 to $0.0822 as it wrote 13,097 tokens to the cache. Call 2 fell from $0.0688 to $0.0088 by reading those tokens back. The totals were $0.1347 uncached against $0.0910 with auto caching. The higher initial charge is the write premium of prompt caching.